**Q: My anthropic-sdk-python PR checks an API response at runtime to raise a clearer error. Surely that's justified?**

No. The repository's REVIEW.md flags as Important a new runtime check of an API response, including a model's tool input, or a new runtime type check of input the caller's types cover, where the code could go on without it. A clearer error for a value that would fail anyway isn't a reason, nor is being more idiomatic or robust.

The rule doesn't cover:

- a null check on an optional value
- a value that decides a security or permission question
- a tool runner parsing a model's tool input into the tool's declared type
- reading into an error body that may not be an object, where the read would otherwise throw (the fields read still pass through as-is)